**Preflight checklist: what to have ready before installing an MCP tunnel with Helm**

Anthropic's Helm chart puts the MCP tunnel stack on a Kubernetes cluster as a single Deployment, so that Claude can reach MCP servers through a tunnel. Work through these items first.

1. **Access.** MCP tunnels on Claude Platform are in research preview. Request access at claude.com/form/mcp-tunnels.
2. **Cluster tooling.** You must be able to deploy to the cluster with `helm` and `kubectl`.
3. **Egress.** The cluster needs outbound connectivity to two destinations: `api.anthropic.com` on 443 TCP, and the tunnel edge on 7844 over both TCP and UDP.
4. **Something to expose.** At least one MCP server must be running, and the cluster must be able to reach it at the address you will list under `gateway.config.routes`.
5. **An authentication path to the Tunnels API.** The recommended path is programmatic access, which uses Workload Identity Federation and requires a federation rule scoped to `workspace:manage_tunnels`. The other path is manual provisioning, which skips programmatic access.
6. **A tunnel.** The Deployment attaches either to a tunnel that the chart's setup hook creates, which is possible with programmatic access, or to one that you already created in the Claude Console.

Choosing manual provisioning adds four items, because that path always begins with a Console-created tunnel:

- Collect the tunnel's token from the Console, and record its tunnel domain.
- Have `openssl` 1.1.1 or later available, and generate a CA and a server certificate yourself.
- Register that CA in the Console.
- Supply the credentials to the cluster as Secrets.